Priya wrote a handy personal routine for Claude on her laptop, and it works whenever she codes locally. Today she connected to the lab's build server and the routine is nowhere to be found. The cause is where the Code tab of the Claude Desktop app looks for personal skills, the add-ons that extend what Claude can do. A local session loads them from `~/.claude/skills/` on her own machine. An SSH session also reads `~/.claude/skills/`, but it resolves that path in the remote host's home directory, not on the laptop. Her skill exists only on the laptop, so the SSH session never sees it. For the skill to load there, it has to be present in `~/.claude/skills/` under her home directory on the build server.